An invoice-processing service on Claude Sonnet 5 (`claude-sonnet-5`) makes the model call its extraction tool on every request, switches thinking off, and rewrites earlier messages to shorten long jobs. After the developer changes only the model ID to `claude-sonnet-5-6`, Messages API requests begin failing.

The service touches all three of the biggest changes between these models. On Claude Sonnet 5.6, thinking can't be disabled, so the request omits `thinking` or sets its type to `"adaptive"`. Forced tool use, meaning a tool choice of `any` or `tool`, returns an error; `auto` and `none` are accepted. Edits to earlier turns also return errors, so content before any thinking block that is sent back has to stay as it was.

One quieter change remains: default effort, which governs how much the model thinks, goes from `high` to `medium`. Input and output prices are unchanged from Claude Sonnet 5.